The `Read` tool lets Claude analyze images, PDFs and other visual content in an agent built with the Claude Agent SDK. Enabling it supports multimodal research, meaning research beyond plain text: charts in market reports, diagrams in technical docs and screenshot comparisons for competitive analysis. In Python it can be listed next to web search:

```python
ClaudeAgentOptions(model="claude-opus-5-5", allowed_tools=["WebSearch", "Read"])
```